If Claude stays silent in Slack channels for an organization on a Team plan, one thing to check is whether the plan has been funded. Channel work in Claude Tag bills to the organization's usage balance, and an unfunded Team plan has no such balance. An admin first purchases credits at `claude.ai/admin-settings/usage`. After that comes the other step that Team plans require before anything runs: setting the Claude Tag spend limit, the monthly cap on that usage.